`unsplash-chatbot` is an official Zoom sample that sends Unsplash photos in Zoom Team Chat. It is one of several example bots that the partner-built Zoom plugin in Anthropic's `knowledge-work-plugins` repository lists under Team Chat & Chatbots. The others include `vote-chatbot`, a voting bot for Team Chat; `catbot`, a cat photo bot; and `zoom-team-chat-shortcut-sample`, a recording management shortcut. Each is a repository under github.com/zoom.